The maker of a sales-email assistant gave the live product a new name, and Anthropic's review came back negative. He has since edited the name again, expecting that to put him back in the queue, but nothing has moved.

For a Linked billing app in the Claude Platform OAuth beta, a **Not approved** result can't be cleared from the developer's side. Publishing the app again isn't available to him, and further edits don't begin a fresh review. The way to get another review is to ask Anthropic support at https://support.claude.com/en/articles/9015913-how-to-get-support.

In the meantime, a rejected change to a live app isn't rolled back: it remains in effect. New connections also remain restricted to people on the app's **Test users** list, while customers who had already linked stay linked.